When a team using Claude Enterprise needs several skills, connectors, and sub-agents installed together as one toolkit, the package that does this is a plugin. Installing one doesn't widen anyone's access: if a member's groups lack a connector or capability, the bundle won't supply it. Admins also don't need a separate rule for these bundles, because the posture that sets who may create, share, and scale skills applies to plugins too.